The domain question in `/scaffold-commerce-agent`, from the commerce-builder plugin, sets `domain_search_notes` and `domain_rules` and then examines the catalog's shape. It asks whether items are sold with options and how the platform models them: parent and child records, rows linked by a group key, or a product shell with variants. It asks whether a price depends on the request and whether one item comes from several sellers. For a merchant agent it asks which figures the platform cannot supply. The default is no options, one price per item, and every figure available.